"A complete guide to building skills for Claude," published on January 29, 2026, was written by Anthropic to fill a gap it had noticed. Anthropic found that people wanted more detailed guidance on building effective skills, which are workflows taught to Claude once and applied consistently. The guidance people wanted ran from planning and structure to testing and distribution, for standalone workflows and MCP-enhanced integrations alike.